**What's the smallest valid `mcp-proxy` config for a Claude Enterprise MCP tunnel? I want one server working before I tune anything.**

You need only `routes`. It's the one required setting for `mcp-proxy`, the proxy in the MCP tunnel stack, and it has no default, so you must supply it. The value is a map: each key is a route name, and each value is an address written as `scheme://host:port`. Stop at the port, because the address must not contain a path.

```yaml
routes:
  wiki: http://10.0.4.12:8080
```

The name `wiki` and the address are placeholders for your own. If you use an `https://` address, that route also needs `upstream.tls.include_system_cas: true` or `upstream.tls.ca_file`.